Asked "What's the weather in San Francisco?" with a custom weather tool available, `claude-opus-5-6` called `get_weather` with `{"location": "San Francisco, CA"}` in one Claude Messages API example. Code using the Anthropic Python SDK reads those details from the `tool_use` block in `response.content`. The tool's name comes from `tool_use.name`, the arguments from `tool_use.input`, and the identifier needed for the reply from `tool_use.id`:

```python
tool_use = next(block for block in response.content if block.type == "tool_use")
tool_name = tool_use.name
arguments = tool_use.input
call_id = tool_use.id
```